The Session Join Pattern guide is a file in the partner-built Zoom plugin, which is part of Anthropic's knowledge-work-plugins GitHub repository. Within the plugin, its path is `skills/video-sdk/linux/examples/session-join-pattern.md`. It presents a complete, working example of joining a Zoom Video SDK session on Linux. The example covers four areas: generating the JWT (JSON Web Token) needed to join, configuring the session, handling events and cleaning up.